**Post-incident review: a nightly cleanup job and Claude Managed Agents**

*What happened.* A team running a report-writing agent on Claude Managed Agents added a scheduled job to reduce clutter. The job called the SDK's `client.beta.sessions.delete(sessionId)` on every session older than a day, and it archived any environment that had seen no traffic for a week. Two problems followed.

*First problem.* A customer asked why Tuesday's run had never finished. The engineer on call opened the Console session viewer, where sessions left in place after a run serve as the developer's debugging record. The session was gone, because deletion is permanent. Had it survived, its `session.status_idle` event would have answered the question. That event has a `stop_reason` object explaining why the session stopped and what type of action the user must take next. For example, `{"type": "requires_action", "event_ids": ["sevt_123"]}` pairs the reason with an array of event IDs.

*Second problem.* The monthly report could not start. It relied on an environment that the job had archived, and new sessions cannot reference an archived environment. The same rule covers archived agents. Archiving either one is permanent, so the team could not restore the environment.

*A rejected fix.* One engineer suggested replacing deletion with `client.beta.sessions.archive(sessionId)` as a reversible alternative. It is not reversible: an archived session becomes read-only, and no unarchive operation exists.

*Changes made.*

1. The scheduled job was removed, and sessions now stay in place after a run.
2. A session is archived or deleted only when the person who owns it explicitly asks.
3. Before archiving an agent or environment, the team checks that no future session will need it.